A bike mechanic listens to Claude's spoken explanations on her iPhone while truing a wheel, but the replies go by faster than she can follow, and she keeps asking Claude to repeat itself. On Claude Mobile (iOS and Android), voice mode has a setting for both how Claude sounds and how quickly it talks.

She makes the change while she is in voice mode, the app's spoken conversation feature. She taps the gear in the top right corner, then chooses her preferred voice and speed. If she can't find the gear there, she should look lower: on iPhone, it sits at the bottom left in some chats.

These steps are for mobile only. On the web and desktop, the voice is changed in Settings > Capabilities, or in Settings > General if Voice isn't listed there.